The `rfq-to-quote` skill in Anthropic's Claude for Manufacturing plugin has four approval gates, each held by the estimator. Gate 1, at step 4: the estimator sends the questions, so no mail leaves on anyone's behalf. Gate 2, at step 5: the estimator confirms bid or no-bid. Gate 3, at step 8: the estimator confirms the design, so hours come from what was confirmed and not from what was generated. Gate 4, at step 11: the estimator releases the quote. Under the skill, nothing goes to a customer without human release, and the generated model never goes to a customer at all.